A support operations manager wants to know whether a recorded experiment proves that an agent turns down refunds on items that store rules say cannot be sent back. For the 2026-10-08 run in Anthropic's `anthropics/single-agent-loop-kit` repository (`examples/support-desk/example-run/`), the answer is no.

The eval in that run never tried a return that the policy forbids. The refusal now built into `create_return` is proven by the unit test in `fold-returns.diff`, the code change behind the run's v1 variant, and not by the run itself. To see evidence for the refusal, he should ask an engineer to look at that test rather than at the graded results.

A second gap concerns the returns skill. The check that compares runs with and without the skill was not finished, so the run gives no evidence on whether the returns skill earns its place.